`call-list`, the daily call-planning skill in Anthropic's Small Business plugin, takes the ranking produced by the `lead-triage` skill and selects the top `--n` leads, where `--n` is the requested count (default 5). It always returns exactly that many when that many leads exist, whatever the size of the pipeline. Ties go to leads with unanswered inbound signals. If `lead-triage` reports flat scores, `call-list` presents that skill's CRM-fact ladder order instead and tells the owner it has done so.